**I'm the Google Cloud org admin who's been asked to make an exception for Anthropic's verifier service account. What should I know before editing the policy?**

Two details matter when a project is being linked in Anthropic's Verification Portal and domain-restricted sharing blocks it. That policy allows IAM grants only to your organization's members, and the project needs to grant a role to the verifier service account that the portal's command names.

First, scope: if your policy can allow only whole organizations, ask your Anthropic account team for the ID to allow.

Second, timing: a change to the policy can take up to 15 minutes to apply. Tell whoever is linking the project to allow for that delay when running the command again.